A teacher who wants to edit lesson pages directly in Claude and then print them from an exported PDF gets those pages on a single Design canvas, with one canvas made for each lesson and every page sized to US Letter. The directions for building it are in `rendering/claude-artifact.md`, a file of the `k12-lesson-plan-creation` skill in the anthropics/k12-teacher-skills repository on GitHub. Claude turns to that file only on the condition that the skill's step 5b has found a Design type.